The secretary of a rural hall committee has been told about a way to look up grant funders through an AI. The committee has almost nothing in the bank and must approve every expense at a monthly meeting. She needs to know whether she has to ask for money or register an account before trying it.

She needs neither for Community Funding NZ, the plugin by All Too Human in the Claude marketplace. It has no login and no cost, and the database behind it, which covers more than 380 New Zealand community grant funders, is free. The secretary has no Community Funding NZ username or password to create and no fee for the plugin to bring to the committee. She can add it through the "Add to Claude" link on its listing and begin asking about funders for the hall.